**Q: Surely lines like "We answer in 15 minutes" or "Best in the county" are harmless puffery that the ad-manager skill would happily use?**

The skill treats both as risks. In Anthropic's Small Business plugin, the ad-manager skill's ad copy rules tell Claude never to state a response time the owner cannot meet, because "We answer in 15 minutes," once written into an ad, becomes a promise the owner will be held to. The rules also say to avoid superlatives the owner cannot back. "Best in the county" is the example given, and the skill says it invites a challenge and reads as noise. Both rules are conditional: they target response times the owner cannot keep and superlatives the owner cannot support.